**Quality assurance compared with quality control in the clinical-trial-protocol skill**

In Anthropic's anthropics/healthcare repository, the file `04-protocol-operations.md` of the clinical-trial-protocol skill directs Claude to write Section 10.8, Quality Assurance and Quality Control, in about 40 lines. It sits between Section 10.7 Clinical Monitoring (about 40 lines) and Section 10.9 Data Handling and Record Keeping (about 60 lines). The skill's README calls its protocols preliminary only and requires professional consultation.

**Quality assurance (QA)** covers three areas.

- *Standard operating procedures (SOPs).* Sponsor SOPs cover all aspects of study conduct, such as monitoring, data management and safety reporting. Site SOPs cover site-specific procedures such as informed consent, adverse event reporting and lab processing. Training on SOPs is required.
- *Training.* All investigators and coordinators attend a site initiation meeting. Other training addresses the protocol's procedures, eligibility, endpoints and safety, the electronic case report form (eCRF), and intervention administration, especially for devices. All study staff need ICH-GCP (good clinical practice) training.
- *Audits.* The sponsor's QA department audits sites periodically, FDA inspections may be routine or for cause, and sites maintain inspection-ready study files.

**Quality control (QC)** covers data quality, protocol compliance and metrics.

- *Data quality.* The eCRF runs automated range, consistency and logic checks, and the system generates queries for out-of-range or inconsistent data.
- *Protocol compliance.* All deviations are documented and tracked, and recurring ones lead to corrective and preventive actions (CAPA).
- *Metrics.* Query rates, deviation rates, enrollment rates and monitoring findings are tracked over time and reviewed at study team meetings.